Log probabilities, a service tier and a system fingerprint are three values that a developer cannot get when calling the Claude API with the OpenAI SDK. An evaluation script that scores answers by log probability, for example, has no data to work with under Anthropic's OpenAI compatibility layer. On every response, the layer leaves the corresponding fields empty: `logprobs` for the probabilities, `service_tier` for the tier and `system_fingerprint` for the fingerprint.